Fan-out becomes the rule and solo work the exception during part of a session in Anthropic's Claude API example written with the Python SDK for `claude-opus-5-6`. A substantive task, such as tracing a bug across several components, is meant to get an authored and executed workflow of parallel agents, preferably with findings checked adversarially by further agents. Only conversational turns and trivial mechanical edits are left for the model to handle alone. This default multiplies token usage and holds only while orchestration mode is on. It is written in the "Standing consent" section of the `Workflow` tool description, which says to "Author and run a workflow for every substantive task by default".